**Helm chart names in a Docker Compose setup log**

Helm chart names appear in the MCP tunnel setup log for Claude Enterprise even when the install runs on Docker Compose. Translate them like this:

| Name in the log | Docker Compose equivalent |
| --- | --- |
| `tunnel.id` | `TUNNEL_ID` in `.env` |
| `tunnel.domain` | `TUNNEL_DOMAIN` in `.env` |
| A key of the `mcp-tunnel` Secret | A file in `data/` |